Oyelaran runs cloud infrastructure for a company that uses Claude Code through Amazon Bedrock. His team calls models through its own inference profiles, and he wants a developer's choice in the model picker to reach the matching profile. He also wonders why developers are suddenly on a newer Opus.

Claude Code 2.1.73, released on March 11, 2026, accounts for both points. It added the `modelOverrides` setting, which maps model picker entries to custom provider model IDs, such as Bedrock inference profile ARNs. Oyelaran can use it to tie each entry to the ARN his team uses. The same release changed the default Opus model on Bedrock, Vertex and Microsoft Foundry to Opus 4.6; the earlier default there was Opus 4.1.